**`claude_code_security_scan_cancelled` (Compliance API activity)**

`claude_code_security_scan_cancelled` is an activity type in the Compliance API feed, `GET /v1/compliance/activities`. It records that Claude Code Security scans still in flight were cancelled for a project. The project is identified by `scan_project_id`, a string holding the tagged ID of the scan project. The activity also carries `scans_cancelled`, a numeric field. Both are listed as non-optional fields of this activity.